**A harmless-looking write that lands somewhere else**

Luis cloned an unfamiliar open-source repository and asked Claude Code to fix its build. One file in the project was really a symlink, a file that points to another location, committed to the repository and aimed outside the project folder. A shell command writing to that path would change a file somewhere else on his machine.

Claude Code 2.1.287 (October 1, 2026) changed how such writes are handled. When a shell write passes through a repo-committed symlink onto a sensitive file or out of the working tree, Claude Code names where the write lands and waits for a person. The change also covered command lines with a `~` target.

So Luis sees the real destination before the command runs, and the decision is his. Running `claude --version` tells him which release he has installed.